Codetenet, a Claude marketplace plugin from Kasadara Technology Solutions, is described in its listing as "a comprehensive, language-agnostic software engineering skill" for AI coding agents. The listing names eight areas through which the skill guides an agent: architecture, implementation, debugging, refactoring, security, performance, testing and code reviews. According to the same description, the guidance uses established engineering principles and laws.